**Q: If the tricky problem type shows up in the teacher notes or as a bonus question, does `k12-lesson-plan-creation` count it as covered?**

No, neither placement counts. Under the coverage rules in the math reference of Anthropic's `k12-lesson-plan-creation` skill, a structural case (one of the problem types a standard spans) isn't covered if it appears only in prose. That includes the SWBAT learning-goal statement, an anticipated challenge, a teacher move and the Discuss notes. If the prose names a case, a numbered problem must present it to students. A required case also may never be relegated to an optional extension or bonus, because most students would never meet it. Dropping the baseline case isn't allowed either: a set of all-hard problems fails coverage exactly as an all-easy set does.